The `quickdesign` skill requires Claude to show a Nano Banana (`nano-banana-2`) image edit and wait for the user's visual approval before feeding it into Seedance 2.0 R2V as a reference. This gate does not compress in auto mode. The skill justifies it by cost: a Banana edit runs about 12 credits and a Seedance video about 250-500 credits, and it says a wrong reference that is auto-chained into the video step burns 50× the cost.